Ten minutes is the time to wait after the first new object appears in your bucket, specifically under `safeguards-data/slab/` in your organization's folder. If that object arrives at 14:00, for example, keep sending only test requests to the new workspace until 14:10, while existing workspaces carry the real traffic. This timing rule is part of checking the setup of an Enterprise Frontier Safeguards (EFS) workspace, a beta feature, on Claude Models on Google Cloud (Anthropic managed).